A loop can begin and end without anyone starting it when each Claude run is stateless and non-interactive, whether on a CI runner or as an Agent SDK service in a sandboxed container. The start signal may come from a monitoring webhook, a cron job inside the network, or a scheduled GitHub or GitLab workflow. Before that, a team needs a queryable metrics store (Prometheus, the CI system's API or equivalents), read access to the repository, intent.md as structured output, Claude-accelerated PR reviews, hooks bounding actions, and a rollback path in CI/CD. Anthropic's AI-native SDLC playbook names this play "closing the loop".